**My plan: deploy Claude Mythos 5.2 through Claude Platform on AWS, and spread load across Mythos versions for extra throughput. Problems?**

Both halves have one. Claude Mythos 5.2 (`claude-mythos-5-2`), which is limited to organizations verified through Anthropic's verification programs, is available on the Claude API and on Claude Models on Google Cloud (Anthropic managed). Anthropic's docs don't list it for Claude Platform on AWS. For any platform beyond those two, confirm availability on the model's docs page before you build on it.

Spreading load won't add headroom either. Claude Mythos 5.2, Claude Mythos 5.1 and Claude Mythos 5 share one combined rate limit, so requests to any of the three count against the same allowance.